**Q: My agent's conversation in the Anthropic Python SDK tool runner keeps growing. Can I tell it to summarize at a moment I choose?**

Yes, with the `compact-2026-09-04` beta, which puts the timing of compaction in your hands. At the API level, a request carrying the `compaction` param comes back with one `compaction` block, and that block takes the place of the messages it summarizes. On a runner from `client.beta.messages.tool_runner()`, you call `runner.compact_before_next_turn()` and the runner performs those steps itself. The runner won't enable the beta on its own, so pass it when you create the runner:

```py
runner = client.beta.messages.tool_runner(
    max_tokens=1024,
    model="claude-sonnet-5-6",
    betas=["compact-2026-09-04"],
    tools=[search_docs],  # a @beta_tool function
    messages=[{"role": "user", "content": "Find every page that mentions rate limits."}],
)
runner.compact_before_next_turn()
```